A designer tidying his browser data sees claude.ai entries whose names mention color schemes and sidebars. He guesses that they are trackers and considers getting rid of them.

They are Anthropic's own first-party preference cookies, and each lasts 1 year:

- `CH-prefers-color-scheme` on anthropic.com, claude.ai and console.anthropic.com
- `lastActiveOrg` on anthropic.com and claude.ai
- `console-sidebar-expanded` on anthropic.com and claude.ai
- `user-sidebar-visible-on-load` on claude.ai

Anthropic lists the purpose of all four as Preferences and places them among Necessary cookies, the group that provides basic functionality of its Services, including site preferences. Necessary cookies cannot be refused. None of the four belongs to the Analytics or Marketing categories. For control over how and when his personal data is shared or used, the designer clicks "Settings > Help > Your privacy choices" in the overflow menu of claude.ai.